**Can SPIRE push its signing keys somewhere so that our Anthropic issuer stays current? We don't want to publish a discovery endpoint.**

Yes, through a SPIRE Server BundlePublisher plugin. Configure `aws_s3`, `gcp_cloudstorage`, or `k8s_configmap` with this setting:

```text
format = "jwks"
```

On every rotation, the plugin pushes the JWT signing keys to that external storage as a JSON Web Key Set (JWKS).

That handles the first half. The keys land in your storage, and the second step is to update the federation issuer's inline keys through Anthropic's Admin API. The federation issuer is the Workload Identity Federation resource whose keys Anthropic uses to validate SPIFFE tokens for Claude API access. When updating it, also remove superseded keys once tokens signed with them have expired, because stale inline keys remain trusted indefinitely.